Property listings come with many photos, and a developer's listing-writer agent on Claude Haiku 4.5 reads them between tool calls. She wonders whether the model's sense of remaining room covers only words, and whether she should tally picture usage separately and tell it.

No separate tally is needed. Claude Haiku 4.5 and Claude Sonnet 4.5 (retired on Anthropic-operated platforms) are the only models with context awareness: the Claude API automatically tells them their total context window and, after each tool call, how much remains. Image tokens are included in these budgets. An update looks like this:

```xml
<system_warning>Token usage: 35000/200000; 165000 remaining</system_warning>
```

The used figure accounts for the photos in the conversation as well as the text, measured against the 200k-token window. The API adds this tag; her code does not send it.